At a game studio, an engineer is reviewing a pull request for a quest-writing assistant. The code contains the string `managed-agents-2026-04-01`, and she flags it as a leftover to delete, since it looks like neither a model ID nor an agent ID.

That string is a beta header value, and it should stay. On Claude Platform, beta headers open up experimental features and new model capabilities ahead of their arrival in the standard API. Sending one is how a request gets access to something that is still in beta.

The studio's assistant is defined as an agent configuration in Claude Managed Agents, meaning a reusable, versioned bundle of model, system prompt, tools, MCP servers and skills. Agent configurations are in beta on every model, and `managed-agents-2026-04-01` is the header they require. Moving the assistant to a different Claude model would not remove that requirement.